# Critical paths in Claude Code

Claude Code keeps a list of directories, called critical paths, that it protects from `rm` and `rmdir`. It examines these commands before they run. When the target is recognized as one of those directories, the command is a critical-path removal. An allow rule, which is a permission rule that pre-approves a tool, can't approve such a removal. A `PreToolUse` hook that returns `"allow"` can't either. Both limits hold even in permission modes that skip other prompts. How Claude Code then handles the removal is decided by the permission mode of the session.

These locations are critical:

- The filesystem root.
- Every top-level directory, meaning a direct child of the root, such as `/usr`, `/etc`, or `/data`.
- Your home directory.
- Your working directory and each of its parents.

Additional working directories follow a narrower rule. They and their parents count only when the command removes a glob under one of them:

```bash
rm -rf <dir>/*   # critical-path removal
rm -rf <dir>     # doesn't trigger this check
```

Two boundaries limit the protection. First, the check can fail to recognize a command, so it is no substitute for a control that the operating system enforces, such as sandboxing. Second, PowerShell's `Remove-Item` and the removal built-ins of `cmd` are outside it. Claude Code examines those with separate checks of their own.